A freight-booking company's nightly integrity job suddenly flags every new Access Transparency event as failed. The job runs `axt-verify`, Anthropic's open-source verifier for the Access Transparency transparency log (beta), a signed, append-only record of those events. It exits with status `1` because the inclusion proofs, which tie an event to the log, do not reproduce the signed root hash.

Check the installed release first. Each log entry, or leaf, has a version, and a release that cannot rebuild a version reports this failure for every event whose leaf has it. If the release is not the newest, copy the state file, keep that copy and the output, and run the newest release on the original `--state` file. A release that rebuilds the version clears the failures.

If the newest release was already running, or the failures survive the upgrade, treat the result as a security finding.